**Seeing an MCP tool's limits, formats and defaults**

An MCP tool's description can state its limits, its formats and its default values. More of that description became visible in Claude Code 2.1.331, through an improvement to the tool search in Code Mode. For people running Claude Code in a terminal on Amazon Bedrock, Google Cloud's Agent Platform, Microsoft Foundry or Claude Platform on AWS, 2.1.331 is also the version that added support for Code Mode in those sessions.